An operations analyst, Wen, wants one number per request on a dashboard: how much of the prompt sent to Claude was reused. For prompt caching in the Claude API, the Claude Cookbook tutorial of August 14, 2024 computes the cached percentage as `cache_read_input_tokens / (input_tokens + cache_read_input_tokens) * 100`, using fields from the response's `usage` object. In the Anthropic Python SDK:

```python
cache_read = getattr(response.usage, "cache_read_input_tokens", 0)
total = response.usage.input_tokens + cache_read
percentage_cached = cache_read / total * 100 if total > 0 else 0
```

Wen should know that this formula leaves `cache_creation_input_tokens`, the tokens written to the cache, out of the total. In the tutorial's conversation with `claude-sonnet-4-5`, turn 1 wrote 187,360 tokens yet printed 0.0% cached over a total of 3 tokens. Turn 2 read 187,360 tokens, wrote 36, and printed 100.0% over 187,363 tokens.